A teaching assistant is preparing a workshop on coding agents and needs a tiny, deliberately broken program that students can hand to an agent and watch it repair. The task has to be small enough to follow step by step, with a clear finish line.

Anthropic's claude-cookbooks repository on GitHub includes such a fixture at `managed_agents/example_data/iterate`. It was made for Claude Managed Agents, Anthropic's hosted runtime for stateful, tool-using agents. The folder holds `calc.py`, which has three planted bugs, and `test_calc.py`, which has three assertions that catch them.

The fixture is used by `CMA_iterate_fix_failing_tests.py`, where the agent's job is to get the tests passing. The folder's README is titled "Iterate, get the tests green". Because the bugs are planted and the assertions catch them, the students know the goal in advance: a passing `test_calc.py`.